A failing batch item on Claude Sonnet 5.6 behaves differently from an ordinary Messages API request when it comes to the prefix check, the test that nothing before a returned thinking block has changed. An ordinary request gets a 400 error by default. The batch item returns no error by default, and the API can drop the thinking blocks that failed. For that reason, tests for edited history belong outside a batch.